Multi-line, tab-indented text doesn't trip the hidden-character rule for a Claude Tag Bundle, since line feeds, carriage returns, and tabs are not treated as hidden. Sending back exactly the text that is already stored also avoids a refusal over characters, because neither the visible-character check nor the hidden-character check runs on identical text. Both behaviors belong to the `instructions` field of Update Bundle in the beta Claude Tag API for Claude Enterprise organizations.